# Questions and Answers: The Cobrowse Token in the Zoom Plugin's Support Guide

**Where is this pattern documented?**
It appears in `skills/general/use-cases/customer-support-cobrowsing.md`, a use-case guide of the Zoom plugin at `partner-built/zoom-plugin` in the GitHub repository anthropics/knowledge-work-plugins. The guide is about letting support agents and customers browse together in real time to resolve issues and complete forms.

**What issues the token?**
An authentication server does, and building it is the guide's first implementation step. Its Express endpoint `POST /cobrowse-token` takes four values from the body:

```javascript
const { role, userId, userName, caseId } = req.body;
```

After signing a JWT (JSON Web Token), the handler logs the session and replies with JSON:

```javascript
logCobrowseSession(caseId, userId, role);
res.json({ token });
```

**How is it signed?**
Signing happens on the server, with the HS256 algorithm. The guide imports `KJUR` from `jsrsasign` and passes it a header, the payload of token claims and the secret in `process.env.ZOOM_SDK_SECRET`:

```javascript
const token = KJUR.jws.JWS.sign('HS256',
  JSON.stringify({ alg: 'HS256', typ: 'JWT' }),
  JSON.stringify(payload),
  process.env.ZOOM_SDK_SECRET
);
```

**How long does it last?**
In the guide's example, 2 hours. The issue time `iat` is counted in seconds:

```javascript
const iat = Math.floor(Date.now() / 1000);
const exp = iat + 60 * 60 * 2; // 2 hours
```

**When does the customer page ask for one?**
The request is sent when the customer clicks the support button. The click handler POSTs to `/cobrowse-token` with `role: 1`, the customer role, and the current case ID.

**What happens to the returned token?**
The page passes it to the Zoom Cobrowse SDK session object, stored earlier as `sessionRef`, to begin co-browsing:

```javascript
const { token } = await response.json();
sessionRef.start({ sdkToken: token });
```